**Q: Which tools in Webex for Claude deal with messages and spaces?**

The Webex Suite MCP, the integration behind the Webex for Claude listing in the Claude marketplace, includes these message and space tools:

- `webex-get-message`
- `webex-search-messages`
- `webex-get-space`
- `webex-search-spaces`
- `webex-manage-space`
- `webex-manage-membership`

Messages and spaces each have a get tool and a search tool, and there are manage tools for spaces and for membership. The listing describes the messaging features as searching across all your Webex spaces and messages, reading or sending messages, and creating and managing spaces, without opening Webex. One of its sample prompts is "Find all my unread messages for today".